**Keys of the `group` object in Get Cost By Dimension**

The `group` object holds a row's dimension values in responses from Get Cost By Dimension (`GET /v1/organizations/analytics/cost`), a beta Claude API endpoint. The example response shows these 24 keys: `actor`, `actor_type`, `agent_id`, `api_key_id`, `claude_project_id`, `claude_tag_category`, `claude_tag_user_id`, `context_window`, `cost_type`, `deployment_id`, `environment_id`, `inference_geo`, `model`, `organization_id`, `product`, `rbac_group_id`, `service_tier`, `session_id`, `slack_channel_id`, `speed`, `tags`, `token_type`, `user_profile_id`, and `workspace_id`. Many of them, including `model`, `product` and `workspace_id`, are null unless that dimension is in `group_by[]`.